**I'm new to running these containers. Our list has downloads.claude.ai and storage.googleapis.com on it. Do sessions need those all the time?**

It depends on your configuration. In a Claude Code self-hosted environment, where cloud sessions run on runners inside your network (public beta on Team and Enterprise plans), both hosts use port 443.

`downloads.claude.ai` is needed at install time, when you install or update Claude Code on the host with the native installer. The `install.sh` script itself comes from a different host, `claude.ai`. At session runtime, `downloads.claude.ai` matters only when sessions install plugins from the official Anthropic marketplace.

`storage.googleapis.com` is used at session runtime for the plugin install counts and metadata shown in `/plugin`.